**Designing under ZDR: I want message threads for chat and Message Batches for overnight jobs, each with resumption on. Does the resumption part change their eligibility?**

It makes no difference either way. Message threads and Message Batches aren't eligible for zero data retention (ZDR), and that holds with Resumable Messages turned on or left off.

Resumable Messages, the beta that pauses a long turn and continues it through a resumption token, are ZDR-eligible themselves, subject to the chosen model's own data retention requirements. That eligibility belongs to the feature and doesn't extend to a thread or a batch that uses it. Both parts of your design therefore fall outside ZDR.